**Q: Before I run a buy-side contract review with claude-for-legal's tabular-review skill, I'd like to know everything the default M&A schema covers. How many columns are there, and what are they?**

The "M&A Diligence — Standard" schema in the corporate-legal plugin's tabular-review skill has 21 columns. In order, their ids are:

counterparty, agreement_type, effective_date, term, auto_renewal, termination_for_convenience, termination_notice, change_of_control, assignment, exclusivity, liability_cap, indemnification, governing_law, dispute_resolution, most_favored_nation, minimum_commitments, ip_ownership, confidentiality_term, insurance_requirements, audit_rights and notices.

Each column puts one prompt to the contract under review. For example, `confidentiality_term` asks "How long do confidentiality obligations survive termination?" and `notices` asks "What is the notice address and method for the target?" The 21 columns are a default that you add to or cut from depending on the deal.